**An MCP request of mine sometimes never gets an answer and just hangs there. What am I supposed to do about that?**

Put a timeout on it. The Model Context Protocol (MCP) specification, version 2026-07-28, says implementations SHOULD establish timeouts for all the requests they send, which prevents hung connections and resource exhaustion. If neither a success response nor an error response has arrived when the timeout period ends, the sender SHOULD cancel the request and stop waiting.

The way to cancel follows the transport. On Streamable HTTP, close the response stream for that request, which itself constitutes cancellation. On stdio, send a `notifications/cancelled` notification that references the request ID.